**Briefing: where Notability uses Claude**

Notability, the maker of a note-taking app, uses Claude both in its product and in its own operations, according to Anthropic's customer story on the company.

**In the product.** Notability Learn, the app's study feature, is served through the Claude Platform. It runs on Claude Haiku 4.5, with one routing rule: quiz questions for Pro subscribers are handled by Claude Sonnet 4.6.

**During the build.** The first version of Learn took two months and was ready to anchor the 2024 back-to-school release. Marc Provost, Chief Product Officer, said the integration went smoothly partly because the team had Claude improve its prompts and fix issues. Live Smart Notes (real-time summaries of recordings), new quiz types, summaries and takeaways came afterward, in updates scheduled around new Claude releases.

**When models change.** Notability introduces a new model slowly while watching perceived performance, and an internal evaluator runs on every release. Senior Engineer Matt Todd said the many different failure mechanisms lead the team to evaluate a lot of output qualitatively. He named user reports from the thumbs up/down buttons as the most important metric.

**Inside the company.** Notability uses Claude Code and Claude Enterprise to ship projects faster, create advanced UX flows and build internal dashboards that measure the impact of a campaign or release. Provost described the change: "What used to live in one person's head or a buried Slack thread now lives in one place that Claude reads and writes as naturally as we do."